A developer hoping to give Claude Opus 4.5 a reasoning token budget will not find it listed on Microsoft Foundry hosted on Azure, nor on Amazon Bedrock outside the bedrock-runtime variant. On those two platforms, the Messages API lists a single model for the feature, Claude Haiku 4.5, marked available. Claude Opus 4.6, Claude Sonnet 4.6 and Claude Mythos Preview are absent as well. The feature is extended thinking, a legacy setting turned on with `{"type": "enabled"}` and `budget_tokens` in the `thinking` parameter.